An engineer at a bank that runs Slack Enterprise Grid plans to log the state of a workspace after each change to its Claude settings, and asks what a successful update hands back.

The Claude API's beta Update Slack Workspace endpoint (`POST /v1/organizations/claude_tag/slack_workspaces/{id}`), part of Claude Tag administration, returns a `BetaClaudeTagSlackWorkspace` object. That object represents a Slack workspace the organization has connected, whether it connected the workspace itself or through its Slack Enterprise Grid, so Grid workspaces are described by the same type.

The object comes with the settings the workspace stores or, with `include_inherited`, the settings that apply in it. Her log should treat these as two different views: a setting cleared with null is one the workspace inherits. She can write the returned object to the log after each update.